Completion certificates from an online calligraphy course need the student's full name and sometimes print blank. The developer also wants to log when each student last proved who they are, and to tie each login token to the request that started it.

Three ID token claims in signing in with Claude (a Beta Service) cover this:

- `name` is the full name on the Claude account. It appears only when the authorization request includes the `profile` scope and the account has a name, so the course needs a fallback.
- `auth_time` is the time the person last authenticated to Claude.
- `nonce` repeats the value sent in the authorization request and is absent if none was sent. An app that sends one should check it.

An ID token from a refresh has neither `auth_time` nor `nonce`.